**Briefing: the Noibu plugin for Claude**

The Noibu plugin appears in the Claude plugin marketplace at claude.com/marketplace/plugins/noibu. It is built for ecommerce, and it gives Claude a direct connection, through Noibu, to data about the user's store.

**Store data it reaches.** Three kinds of store data are named for this connection:

- session data
- error data
- conversion data

**Other platforms it reaches.** The plugin's connections extend past the store data. It also links Claude to three categories of platform:

- marketing platforms
- support platforms
- commerce platforms

The marketplace listing describes these as the platforms "that put insight into motion." With both sets of connections, the listing says, the plugin "bridges the gap between customer experience and revenue."

**What users are told they can do.** The listing presents the plugin as more than a tool for examining data, using the phrase "Go beyond analysis." It then names three activities. An ecommerce user can surface what is costing the store revenue. That user can also take action across the stack. Finally, the user can build workflows that automate work end-to-end.

**Summary.** Noibu's plugin joins Claude to an ecommerce store's session, error, and conversion data and to marketing, support, and commerce platforms. Its listing claims that users can find revenue losses, act across their stack, and automate work through workflows.